**Finding where to change a hook in Claude Code**

A user looking at a hook in Claude Code needs to know what kind it is and where it can be edited, and a fixed pointer to settings.json did not answer that for every hook. Claude Code 2.1.281 (September 23, 2026) replaced the fixed pointer with both pieces of information: the kind of hook and the place to change it. They appeared on a hook's detail screen, reached through the `/hooks` command.